At a catering company, the one developer wrote an MCP server that lets Claude check the week's delivery schedule. It runs on his computer through Claude Code. Now the drivers want to ask Claude about their stops from their phones, and the office staff want the same in a browser.

The local setup can't serve them, because a web page or a phone app can't start an MCP server on someone's computer. For other people to use the server from the Claude app on the web or on a phone, the developer has three jobs. He runs the server over HTTP, which in the MCP Python SDK means `mcp.run(transport="streamable-http")`. He adds sign-in, since without it anyone who has the URL can call the tools. Then he hosts the server at a public HTTPS URL.